Custom content documents in the Citations feature and `search_result` blocks in the Claude Messages API are cited on the same model. In each, the developer supplies text already divided into blocks, and a citation refers to a range of those blocks by index. For search results, the range is given by `start_block_index` and `end_block_index`. Smaller blocks produce finer citation boundaries, and one combined block means that the full text is returned with each citation.